Before a customer meeting, a rep may want one brief that says who is attending, what the account's history is, what transcripts show about earlier calls, where open opportunities stand, and which discovery questions to ask. Claude's Sales plugin includes a ready-made skill, meaning saved instructions for one task, that prepares exactly this. With the plugin added, typing `/call-prep` in any chat starts it.